**Q: I bumped the `anthropic` Python package from 0.x to 1.x and now `raw.parse()` in my async service hands me a coroutine instead of a message. What did I break?**

Nothing in your logic. On an async client such as `AsyncAnthropic`, `.with_raw_response` now returns an `AsyncAPIResponse`, and its four body-reading methods are coroutines: `parse()`, `json()`, `text()` and `read()`. Each needs an `await`.

```python
raw = await client.messages.with_raw_response.create(...)

# 0.x
message = raw.parse()

# 1.x
message = await raw.parse()
```

This is a breaking change for async code specifically. With the sync client you get an `APIResponse`, and `raw.parse()` is written exactly as it was in 0.x.